**JSON parser chokes on a downloaded batch file**

*Downloaded my Claude Message Batch results and parsing the whole file as one JSON document fails. Corrupt download?*

Probably not. The Message Batches API delivers results in `.jsonl` format, so the file is parsed line by line. Each line is a valid JSON object on its own and represents the result of a single request in the batch. A line has a `custom_id` naming the request and a `result` describing the outcome:

```jsonl
{"custom_id":"my-first-request","result":{"type":"succeeded","message":{"id":"msg_01FqfsLoHwgeFbguDgpz48m7","type":"message","role":"assistant","model":"claude-opus-5-6","content":[{"type":"text","text":"Hello! How can I assist you today? Feel free to ask me any questions or let me know if there's anything you'd like to chat about."}],"stop_reason":"end_turn","stop_sequence":null,"usage":{"input_tokens":10,"output_tokens":34}}}}
```

One more detail for your parser: batch results use the API version of the request that created the batch.